A developer of a home-automation assistant notices that a leaked API key sits in one of the agent's saved notes right now. She tries to wipe the newest snapshot of that note from history and finds she cannot.

The order of steps is the problem. In Claude Managed Agents memory stores (beta), each change creates a memory version, and redaction scrubs content from historical versions. The version that is the current head of a live memory cannot be redacted. She must first write a new version or delete the memory, and then redact the old one. In Python, `mem` is the note, `store` its memory store, and `version_id` the snapshot with the key:

```python
client.beta.memory_stores.memories.update(
    memory_id=mem.id,
    memory_store_id=store.id,
    content="Thermostat schedule: 20 C on weekdays.",
)
client.beta.memory_stores.memory_versions.redact(
    version_id,
    memory_store_id=store.id,
)
```

After the update, the snapshot holding the key is no longer the head and can be scrubbed.